**Q: My `PermissionDenied` hook in Claude Code returns `retry: true`. I've been treating that as "always run the refused call again." Still accurate?**

No, the retry is conditional. Claude Code 2.1.331, released November 23, 2026, changed what `retry: true` from a `PermissionDenied` hook tells Claude about a call that was refused. The instruction became to make the refused call again only if the user asked for that call.

A refused call that you requested yourself qualifies for the retry. A call that you never asked for does not meet the condition, so don't design the hook on the assumption that `retry: true` repeats every denied call.